**Scope of the `user.interrupt` event on the primary thread**

The `user.interrupt` event in Claude Managed Agents (beta) ends the agent's current turn when you send it without `session_thread_id` or with the primary thread's ID. Its reach stops there. Workflow runs, which are background executions of programs the agent wrote to coordinate many agents, are not ended by it. Each run might pause or might keep going, and the run's events might not reveal which of the two happened. In the Python SDK:

```python
client.beta.sessions.events.send(
    session_id,
    events=[{"type": "user.interrupt"}],
)
```